A network administrator, Hana, is updating her office's address inventory for IPv6. The developers down the hall use the Claude API, and she wants to label Anthropic's addresses so that she recognizes them in her logs instead of looking up each one by hand.

The value she needs appears in the evaluation answers of the Claude Cookbook guide on retrieval augmented generation, published July 2, 2024. There, Anthropic's IPv6 address range is given as:

```
2607:6bc0::/48
```

The judge in that evaluation found the generated answer identical to the reference answer, with both stating this range. Hana can record the entry exactly as written, including the `/48` suffix, and note beside it that the figure comes from a guide dated July 2, 2024.